**Whose prices apply when a fallback model answers?**

*If I request Claude Opus 5.5 and Claude Opus 5 ends up answering via `fallbacks`, is it all charged at the Opus 5.5 rate?*

No. Server-side fallback, the beta Claude Messages API feature that retries a refused request on another model, bills attempt by attempt. Whichever model ran an attempt supplies the prices for it. In your case the attempt on `claude-opus-5-5` is billed at Claude Opus 5.5 prices and the attempt on `claude-opus-5` at Claude Opus 5 prices.

The response's `usage.iterations` array has entries that carry a `model` and token counts, and an entry of type `fallback_message` shows that a fallback model ran. The "Server-side fallback pricing" page covers how to read those figures.